# Worked example: reading three plugin activities from the Compliance API

A query to `GET /v1/compliance/activities` returns three activities about one plugin version. The excerpts show selected fields, with placeholder IDs.

**The version appears.**

```json
{"type": "claude_plugin_version_created", "marketplace_id": "<marketplace>",
 "plugin_id": "<plugin>", "plugin_version_id": "<version-2>",
 "is_initial_version": false, "origin": "upload"}
```

The plugin in `plugin_id` gained the version in `plugin_version_id`. Because `is_initial_version` is false, this version did not create the plugin. The `origin` explains how the version came to exist, and its other possible values are `library_publish`, `marketplace_sync` and `unspecified`.

**An administrator allows it despite the scan.**

```json
{"type": "claude_plugin_security_scan_override_updated", "action": "allowed",
 "plugin_version_id": "<version-2>",
 "scan": {"assessment": "warn", "reason": "covert-record-tampering",
          "secondary_reasons": []}}
```

The `scan` object is a snapshot of the security scan in effect for the version at that moment. Its `reason` holds the main reason code behind the scan's own warn or fail verdict, here `covert-record-tampering`. Further codes that the scan reported belong in the `secondary_reasons` array, which is empty in this excerpt.

**The served version is updated.**

```json
{"type": "claude_plugin_served_version_updated", "plugin_id": "<plugin>",
 "to_plugin_version_id": "<version-2>", "trigger": "manual"}
```

This type is recorded when an administrator or the owner chose a version, when a saved or synchronized version became the served version, or when an accepted library submission was published into the plugin. The `trigger` states the cause, and it can also be `library_publish`, `marketplace_sync`, `save` or `unspecified`.

The `origin` and `trigger` lists overlap without being identical. Both include `library_publish`, `marketplace_sync` and `unspecified`. Only `origin` has `upload`, and only `trigger` has `manual` and `save`.